**Q: How would I write Express code that figures out which Zoom permissions a request's token is missing?**

The Authorization Patterns reference in the Zoom plugin for Claude shows an example Express.js middleware factory, `requireScopes(requiredScopes)`, which takes the scopes a route needs and returns the middleware. It strips the `Bearer ` prefix from the authorization header, looks up the token's information with a helper named `getTokenInfo`, splits the space-separated `scope` string into a list, and filters the required scopes down to those the token lacks. The relevant lines are:

```javascript
const token = req.headers.authorization?.replace('Bearer ', '');

const tokenInfo = await getTokenInfo(token);

const tokenScopes = tokenInfo.scope.split(' ');
const missingScopes = requiredScopes.filter(
  scope => !tokenScopes.includes(scope)
);
```

If `missingScopes` has any entries, the middleware answers with a 403.